**I've shipped plenty of plain chat integrations. How far does the Claude Academy API course go on letting Claude call my functions? Just a single-call demo?**

It goes beyond one call. In "Building with the Claude API", the module "Tool use with Claude" opens with an introduction and a project overview, then covers tool functions, tool schemas, handling message blocks and sending tool results. From there it teaches multi-turn conversations with tools, followed by a lesson on implementing multiple turns, and then using multiple tools and fine-grained tool calling. Two lessons are devoted to specific tools, the text edit tool and the web search tool. The module closes with a 5-minute quiz, the fourth of the course's eight.